Short vulnerability reports come from throwing away every candidate that cannot be shown to be exploitable. To do that, a set of independent verifier agents tries to disprove each candidate by examining the code itself, not the description of the issue. Their default verdict is false positive, and only a confirmed, real path to exploitation overturns it. Whatever they reject is dropped without ever reaching the reader. This verification step is how Anthropic's Claude Security plugin for Claude Code decides what enters a report, however much effort the scan spends.